Marcus is a staff accountant assigned to a dental practice, a landscaping company and a bakery. On a busy morning he wants to check something for the dental practice, then turn to the bakery, without opening a separate chat for each business. He also wants to know whether his usual level of access still applies as he moves around.

The Intuit Accountant Suite plugin for Claude covers both points. According to its Claude marketplace listing, users can switch between clients in one conversation, and they keep the same role-based access while doing so. Role-based access means that what a person can see and do depends on their role at the firm. The plugin brings firm permissions into Claude along with the client books, so Marcus can go from the dental practice to the bakery inside a single conversation under the access his role already has.